**Q: Is there any case where `--transform` on an `ant` list command sees the whole page rather than one record?**

One: `--format raw`. In every other format, Anthropic's `ant` CLI runs the `--transform` path once per item on a list endpoint, so the response envelope (the wrapper around the items) is not what the path addresses. The path uses GJSON syntax and starts at a single item's fields:

```sh
ant beta:agents list --transform '{id,name,model}' --format jsonl
```

With `--format raw`, the path applies to the whole page, so one written for a single item must be rewritten for it. Pass a format explicitly at a terminal: with no `--format`, list commands open the interactive `explore` view, which ignores `--transform` on lists.